**Q: If I give `k12-lesson-differentiation` my students' exit tickets after it drafts a science plan, I expect the whole approach to get overturned. Fair?**

Usually not. The science reference for Anthropic's `k12-lesson-differentiation` skill says formative assessment data "rarely inverts the default approach in science but meaningfully sharpens it."

After generating the default tiered plan, the skill has Claude ask for notes from the last lesson: observation notes, CER (claim, evidence, reasoning) samples, or exit ticket results. That evidence can replace the assumed misconception with a confirmed one. It can also clarify whether students are stuck at the observation→representation step or the representation→explanation step, which shifts where the scaffold focuses.